**I assumed every tool result lands in Claude's context window no matter how the tool is called. Does programmatic tool calling really change that, and why is it faster?**

It does change that. With programmatic tool calling on the Claude API, your tools are invoked by code that Claude runs in a code execution container, and the results go to that code. The script can filter or aggregate large outputs, or write them to files, and the context window receives only the final output.

The speed gain has a separate cause: between tool calls inside one code execution, the model is not re-sampled. Strictly sequential workflows are a weak fit, because when Claude must reason over each result before the next call, the script cannot skip that round trip.